"Show me only what the agent saved about wedding venues," says the owner of an event-planning app. The agent, built on Claude Managed Agents, keeps files such as `/venues/barn.md` and, next to them, an older folder named `/venues_old/` that should stay out of the report.

The files belong to a memory store, the public-beta feature that holds text documents across sessions. Listing it with the Python SDK accepts `path_prefix`, which scopes the results. Include the trailing slash: `"/notes/"` matches `/notes/a.md` but not `/notes_backup/old.md`. By the same rule, `"/venues/"` keeps `/venues_old/` out.

```python
for m in client.beta.memory_stores.memories.list(store.id, path_prefix="/venues/"):
    print(m.type, m.path)
```

The `agent-memory-2026-07-22` beta header is added by the SDK; sending `managed-agents-2026-04-01` alongside it on this request returns a 400.